**Can an integration detect that an add-in conversation was deleted?**

It cannot do so through the Compliance API's local session endpoints. When a Claude Enterprise user deletes a conversation inside the Claude add-in for Google Sheets, Docs, or Slides, or inside Claude for Microsoft 365, the deletion never leaves the client. The session goes on appearing in list results, and only retention takes it out. A developer looking for a deletion timestamp will find none, because local sessions do not carry `deleted_at`.